Compliance API access is provisioned through a setup of its own. The reason is that Anthropic's audit and compliance data uses its own key types. An organization that has already created a Console Admin API key for the Claude Code Analytics API, or an Analytics API key for the Claude Enterprise Analytics API, has completed the key steps for product analytics. Reaching audit and compliance data is a further task, described at https://platform.claude.com/docs/en/manage-claude/compliance-api-access.